**Review notes: Bash permission rules and sandbox settings in Claude Code**

A teammate proposed these two allow rules, which let Claude Code run matching shell commands without a prompt, along with a broad wildcard in the sandbox's `allowedDomains` list:

```
Bash(find:*)
Bash(rm:*)
```

*On `Bash(find:*)`.* The description claims that this rule approves every `find` command. Claude Code 2.1.113 (April 17, 2026) stopped such rules from auto-approving `find -exec` and `find -delete`, so those two forms fall outside the automatic approval.

*On `Bash(rm:*)`.* For macOS users, 2.1.113 began treating `/private/etc`, `/private/var`, `/private/tmp` and `/private/home` paths as dangerous removal targets under this rule. Sandbox auto-allow is no way around the safety check either. Version 2.1.116 (April 20, 2026) closed that route, so auto-allow no longer bypassed the dangerous-path check when `rm` or `rmdir` targeted `/`, `$HOME`, or other critical system directories.

*On the deny rules.* The author wanted to duplicate each Bash deny rule for `sudo` and `env` prefixes. As of 2.1.113, deny rules matched commands wrapped in `env`, `sudo`, `watch`, `ionice`, `setsid` and similar exec wrappers, which are commands that run another command. The duplicates can go if everyone runs that version or a later one.

*On the wildcard.* One domain covered by the wildcard should stay blocked. Rewriting the wildcard as a long list is unnecessary, because 2.1.113 added `sandbox.network.deniedDomains`, which blocked specific domains even when a broader `allowedDomains` wildcard would otherwise have permitted them. Please list the domain there.